Stale prompt text that no longer fits the model has a different cost from over-obeyed instructions: it lowers accuracy instead of raising spend. Anthropic's support-desk evaluation tested three such patterns on Claude Opus 5: a retired thinking setting, contradictory rules, and a hand-rolled scratchpad that conflicts with the model's own thinking. Removing each one restored accuracy.